**I'm curious about the reasoning in MCP's succession rules. Why 30 days, and why a two-thirds vote while the lead role is empty?**

Each choice in SEP-2085 (created 2025-12-05) answers a specific risk for the Model Context Protocol project. If every Lead Maintainer departs, the Core Maintainers hold clear fallback authority to select new leadership, which prevents a governance vacuum. The 30-day limit on appointing a successor keeps the process prompt while still leaving adequate time to deliberate. Requiring a two-thirds vote of Core Maintainers until the new Lead Maintainer is appointed means that major decisions during the transition have broad support. SEP-2085 is a Final, historical record of the accepted design and doesn't track later changes.